A team may want Claude Code to run npm scripts freely, check before pushing, and stay out of env files and `secrets/`. It gets this by committing `allow`, `ask` and `deny` rules under `permissions` in the repository's `.claude/settings.json`:

```json
{
  "permissions": {
    "allow": ["Bash(npm run *)"],
    "ask": ["Bash(git push *)"],
    "deny": ["Read(./.env)", "Read(./.env.*)", "Read(./secrets/**)"]
  }
}
```

The protection has gaps. Rules match as written, so `git -C . push` isn't caught by the ask rule. Denied reads stop only file tools and recognized file commands like `cat`, so `grep -r` launched from the containing directory can still reach the file. Each teammate must trust the folder itself before the npm rule works.